**If a Compliance API project delete comes back with `deletion_not_run`, the project is fully intact, correct?**

Not necessarily. The error describes only the request that received it. That request deleted nothing, but an earlier request for the same project might already have deleted some of its sessions.

The response is a 503 with type `overloaded_error`, the code `deletion_not_run` in `error.details.error_code`, and the message "The delete was not run, and nothing was deleted." Two calls return it when they could not run:

- `DELETE /v1/compliance/apps/projects/{project_id}` on a project in the new projects experience
- `DELETE /v1/compliance/apps/chats/files/{claude_file_id}` on one of that project's files

Whether to retry depends on the `x-should-retry` response header: back off and retry on `true`, and stop on `false`.